**Incident review: recent messages disappeared after compaction**

*Symptom.* A tutoring app built on the Claude API with the Python SDK was supposed to use keep-tail compaction, the beta pattern that follows a summary with the latest turns verbatim. After each compaction, the student's last two exchanges were no longer in the history in their original wording.

*First cause.* The code passed the entire history to the compaction request, as the standard on-demand compaction loop does. The team had assumed that some option would spare the newest messages. No parameter does that, and the API summarizes each message it is given. The fix was to cut the history in application code, into `older` (before the cut) and `recent` (from the cut on), and to submit `older` alone.

*Second cause.* The swap line was also inherited from the standard loop, which overwrites the whole history with the returned message. That discarded `recent`. With `summary` as the compaction response, the corrected lines are:

```python
if summary.stop_reason == "compaction":
    history = [{"role": "assistant", "content": summary.content}, *recent]
```

The summary leads as an `assistant` message, and the history stays as it was under any other stop reason.

*Third cause.* A cleanup helper stripped thinking blocks from `recent`. It was removed, because kept turns have to be resent exactly as stored, thinking blocks included. The following request now reads block first, kept turns next, new `user` message last.

*What needed no change.* Keep-tail compaction departs from the standard loop in just two places: what is sent for compaction and what follows the block. The `stop_reason` check, the rules for continuing from the summary and the requests made after the swap were left alone.